**Q: What's the third argument to `callTool` and `approvedByUser` in the Managed Agents TypeScript reference loop? Can I ignore it?**

It's an `AbortSignal`, and you shouldn't ignore it. Both functions are yours to write: `callTool` executes a custom tool, and `approvedByUser` asks a person whether a call may run. In the simple Claude Managed Agents streaming example they take only `(name, input)`. Anthropic's reference custom tool loop (`client.beta.sessions`, `@anthropic-ai/sdk` 1.19.0 or later) passes a signal as well:

```typescript
const approved = await approvedByUser(call.name, call.input, signal);
text = await callTool(call.name, call.input, signal);
```

Each function should stop when its signal aborts. In practice, `callTool` should quit the work it is doing, and `approvedByUser` should stop waiting for an answer.